# Questions and answers: what later requests must keep after an async tool call

Async tools on the Claude API, available on models that support them, let an application answer a custom tool call with a running result (`"status": "running"`) and send late results, meaning further `tool_result` blocks for that `tool_use_id`, afterward. Doing so constrains the rest of the conversation.

**Can I prune progress updates while the job is still going?**
No. A running call needs its `tool_use` block and all of its results to remain in `messages`.

**What can be removed after the call ends?**
The rule loosens. If `messages` still contain a later result of the call, the call itself and its first result have to be there too. Keeping the final result of `toolu_01`, for example, means also keeping the `toolu_01` call and its first running result.

**The job is finished. May I delete the tool from `tools`?**
Doing so makes the request return a 400 error. The definition belongs in every subsequent request of that conversation, whether the call is running or has ended.

**How do I stop Claude from using the tool, then?**
Leave the definition in place and use mid-conversation tool changes.

**Does a late result restrict what goes in `content`?**
Almost everything matches an ordinary `tool_result` block. The single difference concerns `tool_reference` blocks, which neither a running result nor a late result can contain.

**My slow tool returns `tool_reference` blocks. What are my options?**
Skip the running result for that call. Let the tool complete, then answer once with a final result that holds the blocks and is the call's first result. Nothing in a tool's definition marks it as async, so you can make this choice call by call.